**Q: Renewed our own cert on a Claude Enterprise MCP tunnel, but `TLS certificate reloaded` never showed up. What is the proxy serving now, and what do I fix?**

The `mcp-proxy` log tells you which case applies.

If it shows `reload cert failed` with no reload after it, the proxy still serves the old certificate. Correct the `tls.crt` and `tls.key` files.

If it shows neither a reload nor a failure, the proxy didn't see the files. Check that you wrote them to the install whose log you are reading.

Docker Compose adds one more case. When the log shows no failure and you replaced the files with `mv` or `install`, create both containers again, and they start with the new files.